**`compaction` blocks and first images on a thread**

A `compaction` block can stop a Claude API message thread (beta) from continuing: the continue request returns a 404 `thread_not_found` when the previous response contains one, or when the new messages contain one that has a summary. The same code can appear when the new messages add something that the stored conversation can't take. One example is the first image in a conversation that had no images before.